`/claude-api prompt-audit` in Claude Code inspects request code, not just prompt prose. In a support-desk example, its top finding was that `budget_tokens` returns a 400 on Claude Opus 5, so the code did not run against its own target model. It also caught contradictory prompt rules and a reasoning scaffold made of `<scratchpad>` plus "reason step by step," which is now a request parameter rather than prose.